**Questions and answers: when does an open call stop needing my answer?**

*For Claude Managed Agents sessions with async tools (beta, header `managed-agents-2026-04-01`), where the agent's scripts make tool calls that stay open.*

**What does an interrupt do to open calls?**
A `user.interrupt` event closes them on the threads that it reaches, and it ends all the open scripts there.

**Can the calls of a single script be closed?**
On the primary thread, a `user.message` can ask the agent to end part of its work. The agent is able to list that thread's open scripts and end one of them, and the server then closes the calls that the script had open. Compliance isn't certain, so interrupt the agent when the script has to end.

**After a reconnect, which calls in the history count as answered?**
Any call with a result on the thread that made it. A built-in or MCP call also drops off the list once it has a confirmation on that thread.

**Should I answer a call from a `terminated` thread?**
No. That thread accepts no further input, so leave its calls out.

**What about an idle thread with `retries_exhausted`?**
Look at the thread's latest `session.thread_status_idle` event. If it has `retries_exhausted`, skip the thread's calls, because the server closes them the next time the thread runs. The event's `session_thread_id` identifies its thread. The spelling is `sessionThreadId` in Java, `sessionThreadID` in PHP, and `SessionThreadID` in C# and Go.